**Lab exercise: grade a PDF essay against a cached rubric with Claude in C#**

**Goal.** Build one Claude API request, using Anthropic's C# SDK, that holds a long grading rubric in the prompt cache, attaches an essay as a PDF and sets the effort level. Assume that `client` is an `AnthropicClient` and that `Anthropic.Models.Messages` is imported.

**Step 1: cache the rubric.** Put it in a `TextBlockParam` inside a `List<TextBlockParam>`, assign that list to `System`, and give the block a `CacheControlEphemeral`. Its `Type` becomes `"ephemeral"` without any assignment.

**Step 2: attach the essay.** Encode the file as base64 and place it in a `Base64PdfSource` within a `DocumentBlockParam`, followed by a text block with the instruction. `MediaType = "application/pdf"` and `Type = "base64"` are filled in by the class.

**Step 3: choose effort.** Select `Effort.Low`, `Effort.Medium`, `Effort.High` or `Effort.Max`, and combine it with `ThinkingConfigAdaptive` to trade cost against quality.

```csharp
string essay = Convert.ToBase64String(File.ReadAllBytes("essay.pdf"));

var response = await client.Messages.Create(new MessageCreateParams {
    Model = "claude-opus-5-6",
    MaxTokens = 16000,
    Thinking = new ThinkingConfigAdaptive(),
    OutputConfig = new OutputConfig { Effort = Effort.Medium },
    System = new List<TextBlockParam> {
        new() { Text = rubric, CacheControl = new CacheControlEphemeral() },
    },
    Messages = [
        new UserMessageParam {
            Content = new List<ContentBlockParam> {
                new DocumentBlockParam { Source = new Base64PdfSource { Data = essay } },
                new TextBlockParam { Text = "Grade this essay against the rubric." },
            },
        },
    ],
});
```

**Step 4: observe the cache.** Run the program with two different essays and the same rubric. After each run, print `response.Usage.CacheCreationInputTokens` and `response.Usage.CacheReadInputTokens`, and use them to verify whether the second request hit the cache.